# Questions before a first chat with GitHub code in Claude

**What does the GitHub integration do?**
It connects your GitHub repositories directly to Claude, which gives Claude comprehensive context for software development tasks. You add a repository by selecting it from a list.

**Do I need a project to use it?**
No. Repositories can be added to a chat as well as to a project.

**How do I add code to a chat?**
Click "+" in the lower left corner of the chat interface and choose "Add from GitHub" in the drop-down. A file browser lets you pick particular files and folders.

**When does Claude read what I picked?**
Claude accesses and processes the content when you send your message, and the content informs its response.

**How much of the repository should I include?**
Begin with a small subset, which helps you get familiar with the way Claude interprets and discusses your code. Selectivity also applies in projects, where the "Configure files" icon sets what Claude analyzes: keep the key files and directories for the current task, and omit unnecessary files to stay within token limits and keep the work focused.

**What if the answer misses the point?**
Ask a follow-up question or request clarification. Iterating on an incomplete first response is recommended practice.

**Can I act on the answer directly?**
Review Claude's work first. Its insights are best combined with human expertise, as an opening for further investigation and for discussion with your team.